Five exceptions typically appear in an NDA. Information falls under them if it is or becomes public without a breach, was already held by the receiving party, was developed independently without reference to the confidential information, came from a third party without restriction, or must be disclosed under law or court order (with notice to the discloser where legally permitted). Which ones a team insists on, how wording may vary, and how a missing one is handled are left to the team's playbook. This carveouts check is part of the nda-review skill in Anthropic's commercial-legal plugin.